An admin who wants to make the trial-forecasting skill available to an organization works in claude.ai, at Organization settings > Plugins & skills > Upload a skill, and the Policy tab's Skills switch must be on. Someone installing only for themselves works in Claude Science instead, at Settings > Skills > Add skill > Upload a skill. Both routes upload one file from the `anthropics/life-sciences` releases, `clinical-trial-forecast-<version>.zip`, which contains Anthropic's Clinical Trial Forecast skill.